**A leaked shell on every run (Python agent toolset)**

If a program using the Anthropic Python SDK leaves one shell behind per run, check where the agent toolset's `bash` tool is going. The leak happens when `bash` is given to a runner that never invokes a tool's `close`, and that runner is `client.beta.messages.tool_runner(...)`. There are three ways around it: switch to `client.beta.sessions.events.tool_runner(...)`, switch to the worker from `client.beta.environments.work.worker(...)`, or keep the Messages runner and filter the tool out first with `[t for t in beta_agent_toolset_20260401(env) if t.name != "bash"]`, where `env` is an `AgentToolContext`.